Lena's app sometimes fails on launch inside Zoom because it calls a function that is not offered where the user opened it. She wants the app to find out what is available first.

The Zoom Apps SDK preflight runbook, in the partner-built Zoom plugin of the anthropics/knowledge-work-plugins repository, supplies a capability probe to run early in app startup so that unavailable APIs are not called. It imports `zoomSdk` from `@zoom/appssdk`, requests five capabilities, logs the running context and supported APIs, and warns if `authorize` is missing:

```javascript
import zoomSdk from '@zoom/appssdk';

async function probeSdk() {
  const config = await zoomSdk.config({
    capabilities: [
      'getSupportedJsApis',
      'getRunningContext',
      'authorize',
      'openUrl',
      'shareApp',
    ],
  });

  console.log('runningContext:', config.runningContext);
  console.log('supportedApis:', config.supportedApis || []);

  const supported = new Set(config.supportedApis || []);
  if (!supported.has('authorize')) {
    console.warn('authorize API unavailable in this context/capability set');
  }
}
```

The logged values show Lena which context she is in and which calls the app can make there.